**`tools/list` and `tools/call`**

`tools/list` and `tools/call` are the two protocol operations for tools in the Model Context Protocol (MCP), where a tool is a function that the model calls and the server runs. `tools/list` discovers the available tools and returns an array of tool definitions with their schemas. `tools/call` executes one specific tool and returns the tool execution result.